Two deliveries are stuck at a translation agency on Claude Enterprise: a brand-new subtitling plugin and a refreshed edition of the existing glossary plugin. The developer wonders whether the refresh might slip through, since that plugin already exists.

It will not while the agency's customer-managed encryption key is unavailable. For an organization that uses such a key, a plugin version's files are encrypted with it, and both upload paths in the Plugins API depend on it:

```
POST /v1/organizations/plugins
POST /v1/organizations/plugins/{plugin_id}/versions
```

The first request creates a plugin and the second creates a version. During the outage, each returns `400` with `cmek_key_disabled` or `cmek_key_network_blocked`, and either can also return `503`. The developer should hold both deliveries in a queue and send them again once the key has been restored.